Garden plans at a landscaping firm are drawn in a desktop design program installed on a virtual machine. The firm's developer receives Claude's list of clicks and keystrokes and needs a routine that turns that list into real activity on the machine.

The computer use tool (`computer_toolset_20260801`, Messages API, here with `claude-opus-5-6`) is a client toolset, so the application executes every call in its own container or virtual machine. Walk through all `tool_use` blocks in the order given, choose a handler from the member `name` and `toolset_name` taken together, and hand it the block's `input`. In this Python sketch, `blocks` is the response's `content` as JSON dictionaries and `handlers` is the firm's own table:

```python
for block in blocks:
    if block["type"] == "tool_use":
        handler = handlers[(block["toolset_name"], block["name"])]
        handler(block["input"])
```

Production code must also halt at the first failed action.